**Q: Am I right that the intake skill in Claude's Legal Clinic plugin produces a summary, and that the student still does the analysis?**

Yes. The skill is called client-intake, and its output is a formatted case summary that the student analyzes and the professor reviews. To get there, client-intake runs a structured intake using practice-area templates. It performs cross-area issue spotting, raises conflict flags and assigns a triage classification. The Legal Clinic listing in the Claude marketplace divides the roles this way: the skill structures the intake and formats the summary, analysis falls to the student, and review falls to the professor.